Some conversations with Claude are worth writing once and using repeatedly. The Model Context Protocol (MCP) lets a server define such a set of messages, which can include both user messages and assistant messages, so that clients can invoke it when needed. The name for this reusable, client-invoked set of messages is an MCP prompt.